**Who can use another person's vault on a self-hosted Claude Managed Agents server**

Starting a session with any user's vault is something an administrator can do on a self-hosted Claude Managed Agents server. Whichever identity provider group receives that power must be trusted with the MCP tokens of all users. Write the group's exact name, such as `cma-admins`, in the issuer entry's `roles` list, and avoid a wildcard pattern like `"eng-*"` when the role being granted is `admin`.